A hotel front-desk tool asks Claude to suggest replies to guest messages. On a bad network day, the clerk watches a spinner for minutes, and the developer wonders how long the Python code is prepared to wait.

The answer is the default request timeout of the Anthropic Python SDK for the Claude API, which is 10 minutes. To change it, pass a float, measured in seconds, as `timeout` when constructing the client:

```python
import anthropic

client = anthropic.Anthropic(timeout=20.0)
```

This client waits 20 seconds on a request instead of 10 minutes. When the limit is reached, the SDK raises `anthropic.APITimeoutError`. Timeouts are also retried according to `max_retries`, which defaults to 2, so the developer should count those extra attempts when estimating how long the clerk might wait.